The load balancer has to be requested explicitly when you start only the server during a Docker Compose restore of self-hosted Claude Managed Agents. This applies to stacks that use the file `docker-compose.scale.yml`. Compare the two forms, which use the service names of release 0.16.0 and later:

```bash
# Without docker-compose.scale.yml
docker compose up --build -d cma-server

# With docker-compose.scale.yml
docker compose up --build -d cma-server lb
```

The extra argument, `lb`, starts the load balancer next to the server.